A developer at a small online furniture shop wants support staff to see a shopper's page without building a separate viewing app. The zoom-cobrowse-sdk skill in the partner-built Zoom plugin (GitHub repository anthropics/knowledge-work-plugins) shows that the agent side of a Zoom Cobrowse SDK integration can be an iframe. The agent page POSTs `role: 2`, which means agent, along with `userId` and `userName` to the shop's own token service. It then points the iframe at the Zoom-hosted agent portal, passing the returned JWT in the URL:

```javascript
const response = await fetch("https://YOUR_TOKEN_SERVICE_BASE_URL", {
  method: "POST",
  headers: { "Content-Type": "application/json" },
  body: JSON.stringify({
    role: 2,
    userId: "agent_" + Date.now(),
    userName: "Support Agent"
  })
});
const { token } = await response.json();

const iframe = document.getElementById("agent-iframe");
iframe.src = `https://us01-zcb.zoom.us/sdkapi/zcb/frame-templates/desk?access_token=${token}`;
```

Zoom supplies the portal itself, so the shop only hosts the page around it and the token endpoint.